A buyer agrees to limit a dataset to one month, then worries. An order placed earlier is still undelivered, and he fears that the date cutoff will drop it.

In the data-consolidate skill of Claude for Manufacturing, the date window applies by entity and does not treat every row alike. There are three kinds of record:

- Activity records are the only ones that narrowing scopes to the window.
- Open commitments are kept by status.
- Reference history is kept by a lookback, a period reaching back in time.

Open commitments and reference history get this treatment because they are exactly the records that later skills in the plugin need. The three kinds and the lookback are defined in `reference/join-keys.md` under *Date windows by entity*. The buyer can check the report, which says which kind each tab of the dataset was scoped as.